A satellite ground-station operator has an agent rewriting its antenna-scheduling code over many hours. After a few disappointing runs on Claude Fable 5.2 at the default setting, a team lead proposes going one notch higher for every engineering agent in the company.

The notch above `high` is `xhigh` effort, and it is not meant as a blanket setting. It is for your hardest long-running coding and agentic work where you've measured a gain. On Anthropic's internal coding evaluations, `xhigh` raised Claude Fable 5.2's scores slightly and used many more tokens. The scheduler rewrite is a fair candidate, so run it at both `high` and `xhigh` against the team's own evals, recording scores and token use. Keep `xhigh` for that job only if the improvement shows up. The other agents can stay at `high`, where most of the capability gain is already reached.